**When a company has several Claude organizations and one Slack workspace**

A parent company and its subsidiary may each have a Claude organization. They cannot both be paired with the same Slack workspace or Enterprise Grid at once, so they should settle which of them will hold the link before anyone connects it. The limit comes from how Claude Tag's workspace pairing works: a workspace or Grid belongs to one Claude organization at a time. The reverse case is allowed, and a single Claude organization can connect multiple Slack workspaces.